Interleaved thinking (reasoning between tool calls) on Claude Models on Google Cloud (Anthropic managed) is available in the Messages API and in Managed Agents for:

* Claude Fable 5.2, 5.1 and 5
* Claude Mythos 5.2, 5.1 and 5
* Claude Opus 5.6, 5.5, 5, 4.8, 4.7 and 4.6
* Claude Sonnet 5.6, 5.5, 5 and 4.6
* Claude Haiku 5.5

Claude Opus 4.5 and Claude Haiku 4.5 are in beta through the Messages API, where they interleave only with the deprecated extended thinking.